# Design Note: Packaging a Monthly Forecast Process as Custom Claude Skills

## Goal

Our analysts build a monthly forecast in several steps, and each person does it slightly differently. Custom skills for Claude, which are expertise packages written by an organization, match this problem: they codify a team's methodology, apply the same standards across interactions and automate multi-step workflows. They also suit teams that want to keep proprietary methods secure, and they remain private to the organization that creates them.

## Decision 1: two skills instead of one

We will write one skill for the forecast method and another for report formatting. Custom skills are composable, so the two can be combined for the full task.

## Decision 2: markdown only for guidance

A skill can bundle several kinds of file, and we will use each for its purpose:

| Need | File type |
|---|---|
| Explaining the method | Markdown |
| Complex calculations | Script in Python (JavaScript or other executable code is also allowed) |
| Standard workbook layout | Excel template |
| Supporting figures and settings | Data or configuration resource |

```
monthly-forecast/
├── SKILL.md
├── scripts/
│   └── process.py
└── resources/
    └── template.xlsx
```

## Decision 3: a shared markdown allowance

Skills load in stages. The Claude Cookbook custom skills notebook of October 15, 2025 places all of a skill's `.md` files in the instructions stage and recommends under 5,000 tokens for it. Splitting text across several markdown files does not take it out of that stage, so we measure the files together.

## Decision 4: handling revisions

The forecast method changes from time to time. Custom skills have version control, which lets us track each change and roll back if a revision turns out worse.